Reviewers of a rewritten module need to know how much weight its equivalence proof can bear. When the old code will not build on the local machine, Anthropic's Code Modernization plugin cannot run both systems side by side, so its tests compare against golden-master fixtures and recorded traces instead, such as captured reports, real production outputs and examples confirmed by an SME (subject-matter expert). Both the plan and `TRANSFORMATION_NOTES.md` must then state that equivalence is trace-based. The instruction comes from the plugin's `modernize-transform` command.